**Checking whether Anthropic is serving a session's git**

To confirm that Anthropic is handling git for a given session on a Claude Code self-hosted runner, search the log for a `[runner:session]` line that includes `governed git ACTIVE`. Opting in doesn't guarantee that line, because Anthropic makes the choice separately for every session, and an unserved one never starts. The opt-in itself shows up when the runner launches:

```
Registering as opted in to Anthropic-managed git (--use-anthropic-git-proxy)
```

Both messages come from runners using the Anthropic git proxy in self-hosted environments (public beta, Team and Enterprise plans).